**Is `anthropic-version` mandatory when changing a service account's workspace role? If I send it, what value?**

It is not mandatory. On the Claude API's Update Service Account Workspace Member endpoint (`POST /v1/organizations/workspaces/{workspace_id}/service_accounts/{service_account_id}`), `anthropic-version` is an optional string header. Anthropic's example request for this endpoint includes it with the value `2026-10-21`, which in curl looks like this:

```bash
-H 'anthropic-version: 2026-10-21'
```

Authentication, by contrast, is required: the call needs an OAuth access token with the `org:admin` scope, and an Admin API key will not be accepted in its place.